The scope of `async_tools` on a Claude Managed Agents session reaches beyond the main conversation. Once enabled, letting the agent work while tool calls run, it applies to the primary thread, to subagents, and to the threads of workflow runs. Calls from these threads that are waiting show up on the session stream as they come. Two kinds of thread fall outside the setting: an advisor's thread and an outcome evaluation's thread.